**Q: My Claude Code plugin should be strict in some projects and relaxed in others. I assume that means shipping separate hooks for each level?**

No, one hook can handle every level. The plugin-settings skill in the plugin-dev plugin (anthropics/claude-plugins-official) describes "Configuration-Driven Behavior": a hook or command reads a field such as `validation_level` from the YAML frontmatter of the project's `.claude/my-plugin.local.md` and branches on it. With the frontmatter text stored in `$FRONTMATTER`:

```bash
LEVEL=$(echo "$FRONTMATTER" | grep '^validation_level:' | sed 's/validation_level: *//')

case "$LEVEL" in
  strict)
    # Apply strict validation
    ;;
  standard)
    # Apply standard validation
    ;;
  lenient)
    # Apply lenient validation
    ;;
esac
```

The skill's sample file sets `validation_level: strict` and also shows `max_file_size: 1000000`, `allowed_extensions: [".js", ".ts", ".tsx"]` and `enable_logging: true`.